**Q: I'm adding Agent Skills support to my coding agent. A user has a personal `deploy` skill in their home directory, and the repo ships its own `deploy` skill. Which one should my client load?**

Load the one from the repo. Whenever discovery turns up two skills with the same `name`, an Agent Skills client needs a deterministic precedence rule, and existing implementations all follow the same convention: project-level skills override user-level skills. Project-level means found relative to the working directory, such as `<project>/.agents/skills/deploy/SKILL.md`. User-level means found relative to the home directory, such as `~/.agents/skills/deploy/SKILL.md`. The project copy wins, and the user's copy is shadowed. Log a warning about the collision so the user can see why their personal version isn't the active one.